A Maintainer who has looked after a documentation area of the Model Context Protocol (MCP) project for seven months wants a say in project-wide technical decisions and asks whether her time served is enough. The role she is describing is Core Maintainer, and it comes by invitation after sustained contribution as a Maintainer.

She clears the time requirement of six or more months as a Maintainer or in equivalent standing, but that is a minimum, and advancement is discretionary. A candidate also needs demonstrated judgment on decisions that affect the whole project and must be trusted across organizations. There are two ways in: a majority of Core Maintainers nominate her and the Lead Maintainers (the project's founding role) approve, or the Lead Maintainers appoint her directly. Removing a Core Maintainer is likewise up to the Lead Maintainers.